**Q: I've heard that Common Room's ROI skill distrusts matches made on a contact's email domain. True?**

True. In path A, the action-first domain match of the roi-attribution skill in the partner-built Common Room plugin, Claude matches each rep action on `domain`, the company's domain. The `contactEmail` domain is a fallback used only when `domain` is null, and those matches are labelled weak. The skill's reason is that for job changers the email often belongs to the previous employer.

Before matching, every domain is normalized. Claude lowercases it and strips any scheme, `www.` or path, so `acme.com/legal` becomes `acme.com`. Free-mail domains are dropped.